A bakery owner assumed an AI assistant on her phone would only be useful for business tasks, and she asked her brother whether it was worth installing for anything else. Anthropic's July 16, 2024 announcement of the Claude Android app pitched it "for work or for fun." It offered four example uses: drafting a business proposal between meetings, translating menus while traveling, brainstorming gift ideas while shopping, and composing a speech while waiting for a flight. The list mixes professional and personal tasks, each done away from a desk. For the bakery owner, that could mean a wholesale proposal on a weekday and gift ideas for her niece on a weekend shopping trip.